**Does one install of a desktop extension cover a whole team?**

If five colleagues want the same local MCP server in Claude Desktop, five installations take place, one by each person on their own system. One colleague installing the `.mcpb` file does not install it for the others. The reason is that installation of an MCP Bundle, the package format for Claude Desktop extensions, is per-user.